# Four assumptions about browser toolset security, corrected

Each claim below sounds reasonable and is wrong for the browser toolset that the Python and TypeScript SDKs offer in beta. "Driver" means the code you supply to operate the browser. "URL policy" means the function the SDK calls to approve a `navigate` URL.

### "The SDK takes care of all the hardening."

It applies three controls, using what you pass in: the URL policy, the confinement of uploads and downloads, and the `confirm` gate. Intercepting requests, setting egress policy on the container, and isolating the browser host fall to your driver and your deployment.

### "Every page load goes through my URL policy."

The policy runs when `navigate` targets a URL. History moves and refreshes (`"back"`, `"forward"`, `"reload"`) don't trigger it. Neither does a link click, a form submission, a redirect, or a request the page issues itself. Those are visible only to the driver.

### "An allowlist plus a firewall keeps the browser off internal addresses."

A redirect or a clicked link can get past the allowlist to private ranges, to link-local addresses such as the cloud metadata address `169.254.169.254`, or to `localhost` and `127.0.0.1`. Container egress rules can shut out the private and link-local cases. A rule enforced outside the container has no way to block loopback.

### "Odd schemes are rejected by default."

The SDK performs no scheme check. Your driver must turn away whatever it isn't meant to open, for example `data:`, `view-source:`, `file:`, and `javascript:`. For most drivers, `http` and `https` are enough. The last two examples deserve particular care, because egress rules are no defense against them. With `file:`, Claude can read files stored on the browser host. With `javascript:`, script runs in the open page even if `javascript_exec` is off.